**Why does my Managed Agents chat UI show nothing, then the whole reply at once?**

That is the default behavior of the Claude Managed Agents session event stream. Assistant text arrives as buffered `agent.message` events, and each one is emitted only after the model request that produced it has finished. Your UI therefore has no text to display while the model is still writing.

The feature you want is called live previews. It adds stream-only events that carry pieces of the text during generation, so a client can render the reply incrementally. Previews are opt-in: add the `event_deltas[]` query parameter with the value `agent.message` when you open the stream at `GET /v1/sessions/{id}/events/stream`. The buffered `agent.message` still follows once the model request completes.